The first question for a lawyer adopting AI, under one piece of advice, is "what do we wish we didn't have to do?" and not "what can AI do?" The idea is that pain points come before technology, so a team looks first at work that is repetitive or draining. This advice belongs to Mark Pike, a product lawyer at Anthropic, who gave it in the company's December 2025 article on how its legal team uses Claude.